**`/etc/synthetic.conf` on a macOS Managed Agents host**

`/etc/synthetic.conf` is the file that makes macOS create `/mnt` as a symbolic link to `/System/Volumes/Data/mnt` for a self-hosted Claude Managed Agents worker (beta, Claude API). The link is needed because the macOS root volume is read-only and `mkdir` cannot create `/mnt`. With administrator rights, you create `/System/Volumes/Data/mnt/memory` on the writable data volume and add a line to this file. Skipping the setup leaves the worker unable to create a memory store's directory. It fails the work item, and the session remains idle with no error event.